**Anything on AWS that gives Claude Mythos 5.1 preserved thinking?**

One AWS option lists it: Amazon Bedrock (bedrock-runtime), in the Messages API. Amazon Bedrock, the separate offering, and Claude Platform on AWS don't list preserved thinking for Claude Mythos 5.1 or Claude Mythos 5.2.

The two Claude Mythos versions share the same coverage. Outside AWS, the feature is listed for both on the Claude API, on Claude Models on Google Cloud (Anthropic managed and Google managed), and on Microsoft Foundry (hosted on Anthropic). Microsoft Foundry (hosted on Azure) doesn't list it for them.

Preserved thinking is what determines whether the model can use a thinking block that your code sends back from an earlier turn.